An airline catering company's developer has a hand-rolled HTTP wrapper for reading staff from its Claude Enterprise (claude.ai) organization. Each new call means remembering two headers, and code review keeps catching one that was left off.

Both headers matter. Every user-management request to the Admin API must include `anthropic-version`, and a cURL request passes the Enterprise Admin API key in `x-api-key` beside it. The Anthropic SDK and the `ant` CLI remove the chore by sending the key and the version header themselves. The developer sets the `ANTHROPIC_API_KEY` environment variable to the Admin API key and drops the wrapper in favor of the Python SDK:

```python
client = anthropic.Anthropic()

users = client.organization.users.list(limit=20)
```

No header code appears, yet both are sent. The key still needs a scope that matches the request, such as `read:members` for listing members.